**Q: Our brand material is scattered everywhere: some in Notion, some in old sales calls, some in design files. Where does the Brand Voice plugin's discovery command actually look, and what is it looking for?**

The `/brand-voice:discover-brand` command, from Tribe AI's Brand Voice plugin for Claude Cowork, names nine places to search: Notion, Confluence, Google Drive, Box, SharePoint, Figma, Gong, Granola and Slack. It works across whichever of these you have connected. On those platforms it looks for five kinds of material: brand guidelines, style guides, messaging frameworks, templates and conversation transcripts. The search therefore covers formal documents as well as records of conversations.